Releases of the Anthropic SDK for Python are not to be published from a contributor's own machine, according to CONTRIBUTING.md in anthropic-sdk-python. Having a `PYPI_TOKEN` set in the environment doesn't change that, because `bin/publish-pypi` is reserved for a GitHub workflow. Changes that come through the automated release PR pipeline should reach PyPI automatically. For other changes, a manual release can be made with that workflow, the `Publish PyPI` GitHub action in `publish-pypi.yml`, which needs an organization or repository secret.